The chat window in a language-tutoring app sometimes shows a reply with pieces out of place. The developer can't tell whether her rendering code is at fault or whether the data arrived in that order.

For Claude Managed Agents (beta on the Claude API and Claude Platform on AWS), the Claude Console's session viewer offers a reference to compare against. Its Inspector side panel has an **Events** tab listing every raw event on the current thread, in the order the server sent it. Selecting an event reveals its JSON.

A streamed message can also have a **Deltas** view of its event deltas, but only if the message streamed while the page was open. So the developer, who needs Developer or Admin access, opens the session from `platform.claude.com/sessions` first, triggers a new reply, and then compares the deltas with what her app displayed.